# Claude Code Review: questions from developers

**Can I make Claude's reviews of my repository more thorough?**
Not from GitHub. Thoroughness is the review level, and a more thorough review costs more. An Owner or Claude Ship admin sets one default for the Claude organization in **Organization settings > Claude Ship** on claude.ai and can override it per repository, so ask one of them.

**What else needs an admin?**
The **Review runs** setting, which decides when pull requests get reviewed, and the choice of which repositories get reviews at all.

**Can I change what a review looks for?**
Yes. Commit `REVIEW.md` and `CLAUDE.md` files to the repository to change what reviews flag, for example to add a check.

**My repository is set to Manual (@claude review). How do I get a review?**
Under Manual, a review runs on request. Comment `@claude review` on the pull request, which requires write access to the repository. Admins pick Manual for busy repositories where specific pull requests are opted in, or so that reviews begin only when a pull request is ready.

**Does that comment work on a draft or a fork?**
It works on both, even though automatic reviews skip them.

**How do I get a review on each push without changing the repository's setting?**
Comment `@claude review always`. It requests a review and subscribes that single pull request to reviews on subsequent pushes. The subscription is for pull requests that aren't drafts and don't come from forks.

**Who pays for a review I request?**
It is billed to your organization.